# Commit message: fix seeding in the report agent's session starter

```text
fix(sessions): correct initial_events handling
```

This change repairs four defects in the Python module that creates Claude Managed Agents sessions (beta header `managed-agents-2026-04-01`) with `initial_events`, the array of events sent at creation.

**Removed `system.message` from the seed list.** The list was shared with a scheduled deployment, whose `initial_events` accept that type. Session creation refuses it, so the two callers now build separate lists.

**Limited outcomes to one, with a rubric.** The builder appended a `user.define_outcome` event per report section, and `rubric` was optional in our config. The API answers 400 when the list has more than one such event, and also when the event has no `rubric`. The builder now emits a single event and requires the `rubric`. The other acceptance conditions match those for defining an outcome on an existing session.

**Dropped the orphan cleanup branch.** After a validation failure we tried to delete a partial session. None can exist, because one invalid event rejects the whole create request and no session is made.

**Moved the seed log line.** It read the create response, which never echoes `initial_events`, so it logged nothing. It now lists the session's events and prints the text blocks of each user message:

```python
for event in client.beta.sessions.events.list(seeded_session.id):
    if event.type == "user.message":
        for block in event.content:
            if block.type == "text":
                print(f"Seeded event: {block.text}")
```

Here `seeded_session` is the object returned by `client.beta.sessions.create`. The module targets the Claude API; most session samples need changes for Amazon Bedrock.